A credit analyst sees that one of the week's top deals was a down round, a round with a downward pricing trend. His habit from spreadsheets is to shade the whole row red.

The funding-digest skill in the S&P Global plugin does not allow that in its Top Deals table. The header row has a near-black (`1A1A1A`) fill with white text, and the body rows alternate between `F5F5F5` and `FFFFFF`. Table cells get no colored fills.

For a down round, a small red text tag, "(↓ down)", may appear next to the amount. The skill also asks that the table be kept tight, because it is a reference and not the focal point of the slide. The analyst's row keeps its gray or white background and gains only the short tag.